Covering many companies in an earnings season means running the same review once for each ticker. The recommended pattern is a separate session for every ticker on the coverage list, with the fan-out handled by the deploying team's own orchestration layer. This advice comes from the README of the Earnings Reviewer (`earnings-reviewer`) managed-agent template in Anthropic's `anthropics/financial-services` repository, which refers to the file `steering-examples.json` for the steering events that direct the agent.